A project-management assistant connects to two MCP servers and also runs a command-line deploy tool. One server uses OAuth, the other takes a fixed bearer token, and the deploy tool wants an API key. The developer is about to paste all three secrets into the agent's system prompt.

Claude Managed Agents (beta) has a place for these: vaults, which store credentials such as MCP auth and API keys for CLIs and SDKs. There are three credential types, `mcp_oauth`, `static_bearer` and `environment_variable`.

In this project the OAuth server gets an `mcp_oauth` credential and the token-based server gets a `static_bearer` credential. The deploy tool, which isn't an MCP server, gets an `environment_variable` credential, whose secret is substituted at egress.

Vault calls go through `client.beta.vaults.*`, where the SDK sets the `managed-agents-2026-04-01` beta header automatically.